# Before you file an issue against the Anthropic Terraform provider

Some behavior of the Anthropic Terraform provider, which is in beta, looks like a bug but is expected. Rule out these three cases first.

**"I changed the token, and the plan shows nothing."** Secret arguments on `anthropic_beta_vault_credential` are write-only: Terraform sends them to the API and stores no copy. A changed value is invisible to Terraform, and the API never returns a secret. Each write-only argument has a `_wo_version` companion, and changing it is how you send a new value. For a rotated `token_wo`, provide the new token and change `token_wo_version` too.

**"The credential exists, but it isn't matched to my agent's MCP server."** Compare two URLs: the credential's `mcp_server_url` and the one in the agent's `mcp_servers` entry. The API looks at the URL alone when it matches the two, so they must be the same.

**"A minor upgrade broke my configuration."** The provider generally keeps to Semantic Versioning 2.0.0 conventions, but a minor version can include some backward-incompatible changes.

## What a useful report contains

When none of these explains the problem, look at the error that the provider printed. For an error returned by the API, it shows the message, the type, the endpoint and the request ID. Open an issue in the GitHub repository `anthropics/terraform-provider-anthropic`, describe what you ran, and include the request ID from that output.